Hobbyists using a woodworking project planner like to change one dimension, see the new cut list, and change another. The planner, built on Claude Fable 5, gets the lists right every time, yet each reply takes long enough that people lose the back-and-forth rhythm. The developer has been trimming the system prompt in hopes of speeding things up.

The setting to change is effort, the primary control on Claude Fable 5 for the trade-off between intelligence, latency, and cost. Two signals call for reducing it: a task finishes but takes more time than it needs, or a quicker, more interactive working style is wanted. The planner shows both.

If it runs at `high`, the default for most tasks, the next steps down are `medium` and `low`, the levels meant for routine work. Claude Fable 5 still performs well at lower effort settings.